"Will I be translating Python samples by hand?" asks a Ruby developer who is adding Claude to a concert ticketing site. A colleague down the hall writes the venue's seating service in Java and has the same worry about building a hosted agent.

Neither has to translate. The `claude-api` skill, an open-source Agent Skill that gives Claude reference material for the Claude API, covers eight languages: Python, TypeScript, C#, Go, Java, PHP, Ruby and cURL. All eight are covered for both the Messages API and Claude Managed Agents (beta).

The skill examines project files to detect the language and loads the matching documentation, so the Ruby project gets Ruby material and the Java project gets Java material. In a project with several languages, Claude asks which one applies. For unsupported languages such as Rust, Swift and C++, the skill provides cURL/raw HTTP examples.